A consultant serves three clients whose code lives on GitLab, Bitbucket and GitHub Enterprise. He wants to hand Claude Code a review URL from any of them on the command line. He has also noticed that short issue-style references in Claude's output open github.com, where those repositories do not exist.

Claude Code 2.1.119, dated April 23, 2026, addressed both points. The `--from-pr` flag was extended to accept GitLab merge-request URLs, Bitbucket pull-request URLs and GitHub Enterprise PR URLs. Shorthand links of the form `owner/repo#N` in output switched to the host of the git remote, where previously they always pointed at github.com.

With that version or a newer one, he passes the client's URL to the flag:

```bash
claude --from-pr <merge-request-or-pull-request-URL>
```